After his company started combining its Claude Code policies, a cloud engineer put an AWS credential refresh command in the lower-ranked policy. The main policy has no such command, so he expected his to fill the gap, yet it never runs.

Under the managed setting `managedSourcesBehavior: "merge"` (Claude Code v2.1.242 or later), some keys are read only from the source that Claude Code would select under the default `"first-wins"` behavior. A lower source's value is ignored even when the selected source sets none. Examples are `apiKeyHelper`, `awsAuthRefresh`, `awsCredentialExport`, `gcpAuthRefresh`, `otelHeadersHelper`, `proxyAuthHelper`, `parentSettingsBehavior`, `modelPicker`, `policyHelper`, `permissions.defaultMode` and `customHeadersHelper`.

He needs to move `awsAuthRefresh` into the selected source. `customHeadersHelper` has an exception for a command set in the same source as `forceLoginGatewayUrl`.